**`setMcpServers()` and tool policies (TypeScript Agent SDK)**

`setMcpServers()` changes or lifts the tool policy of an in-process MCP server while a TypeScript Agent SDK session is running. Pass it the server's config with a new `tools` value, the list of per-tool policy entries supported in Agent SDK v0.3.301 or later. The value applies from Claude's next call to that server's tools. The same call must include the app's other in-process servers and any server added by an earlier `setMcpServers()` call, because it disconnects those that are left out.

```typescript
// config to pass; records comes from createSdkMcpServer()
const updated = {
  ...records,
  tools: [{ name: "delete_record", permission_policy: "always_deny" as const }]
};
```